**Recovering when a billed customer is no longer connected**

Once a customer's connection ends and nothing replaces it, an app that still exists typically sees its requests billed to that customer refused within about 10 seconds. The developer's User profiles page marks the profile **Unlinked**, and linking the customer again can reuse that profile. Code should recognize the situation from either of two Linked billing errors (Claude Platform, beta): `401 authentication_error`, possible when the request uses the ended connection's access token, and `user_profile_billing_not_authorized`.